**Allowed values of `ttlMs`**

`ttlMs`, the millisecond time-to-live defined by the Model Context Protocol (MCP) proposal SEP-2549 (created 2026-04-09, Final), MUST be greater than or equal to 0. The TypeScript schema declares it as:

```typescript
ttlMs: number & { readonly minimum: 0 };
```

A value of 0 means the response SHOULD be considered immediately stale, and the client MAY re-fetch every time it needs the result. Should a server return a negative number, clients SHOULD ignore it and handle it as 0. For binding requirements, the current MCP specification takes precedence over this finalized proposal.